A graduate student in finance wants to narrow a long list of stocks to a few worth studying, then look at the options on them. He needs to know whether Claude can help him find securities, not only discuss ones he already names.

The Clear Street plugin, listed in the Claude marketplace for researching and analyzing stocks and options, includes tools for finding and looking up instruments, the word its tool names use for the securities being looked up. Two are aimed at finding: `search_instruments` and `screen_instruments`. Two are aimed at retrieving: `get_instruments` and `get_instrument_by_id`. For the options side of his project there is `get_option_contracts`. All five appear in the tool list on the plugin's page, claude.com/marketplace/plugins/clearstreet, where "Add to Claude" adds it.